A user research finding can be reinforced in three ways: by varying the method, the people, or the time. Putting one question to interviews, a survey and analytics is called methodological triangulation. Running one method across different participants or segments is called source triangulation. Checking one observation at different points in time is called temporal triangulation. These three kinds are the ones listed in Anthropic's synthesize-research skill, found in the product-management plugin of the anthropics/knowledge-work-plugins GitHub repository.